**Q: Okay, my quarterly estimate is done and it's with my accountant. I'm new to all this. What does the tax-season-organizer skill suggest I do next?**

The natural next step it names is "close the month," which runs `/close-month`. The tax-season-organizer skill, from Anthropic's small-business plugin, points there once the estimate or the 1099 package is in the accountant's hands with its assumptions stated. Its reasoning is that `/close-month` keeps the next estimate running on reconciled numbers instead of the raw register. The quarterly estimate is calculated from year-to-date net income in the ledger, so the state of the books feeds directly into the figure. The suggestion is an offer, and the skill tells Claude to skip it if you already declined it earlier in the same session.